After Jonas enabled support for long-running jobs in his Model Context Protocol client, the same tool started crashing his parser on some calls while working fine on others. The cause is a design feature of MCP Tasks, the extension he opted into: the server decides for each request whether to answer immediately or create a task.

A client that declares the `io.modelcontextprotocol/tasks` extension must therefore handle polymorphic results, meaning two possible response shapes. A supported request such as `tools/call` may return the standard result, or it may return a `CreateTaskResult`, which is identified by `resultType: "task"`. Jonas should check for `resultType: "task"` before parsing. If it is present, his client takes the `taskId` and polls with `tasks/get`. If it is absent, the response is the standard result and his existing code applies.